Hoping to stop the provider from vetting actions in coding sessions, an administrator at a university added a line for `inferenceGatewayAutoModeServerChecks` to `gateway.yaml`. Afterward the gateway wouldn't start.

The university had a third-party deployment of Claude Desktop in which a Claude apps gateway served the settings. Claude Desktop v6.28899.2 (2026-11-19) changed Auto mode for that arrangement: sessions used the provider's safety check, and adding `inferenceGatewayAutoModeServerChecks` to `gateway.yaml` kept the gateway from starting. The key did not belong in that file.

Where a Claude apps gateway serves the settings, the way to avoid the check was to set `autoModeEnabled` to `false` in each policy. That setting turns Auto mode off, so the administrator had to choose between Auto mode with the provider's check and no Auto mode at all.